**How big a rewrite should I estimate for moving a Python async tools loop onto the beta Messages call?**

A small one: the `create` call and four type names. The Python SDK's beta types also have `status` on tool results and the wait tool, so the loop's logic stays the same. Change `client.messages.create` to `client.beta.messages.create`, and import from `anthropic.types.beta`:

```python
from anthropic.types.beta import (
    BetaContentBlock,
    BetaMessageParam,
    BetaToolResultBlockParam,
    BetaToolUnionParam,
)
```

They replace `ContentBlock`, `MessageParam`, `ToolResultBlockParam` and `ToolUnionParam` from `anthropic.types`. Make the move only when you need a beta feature of the Claude API, such as server-side `fallbacks`, and send that feature's beta header. Async tools alone require neither the beta call nor a header.